**I'm writing error handling for our Claude API client. What does a rejection from the IP allowlist look like?**

When your organization has the beta IP allowlisting feature turned on, a request to a covered endpoint from an address outside the allowed ranges is rejected. Taking the Messages API as the example, the response has HTTP status 403, the error is a `permission_error`, and the message reads:

```
Your IP address isn't in this organization's allowed range.
```

That text tells you the request's public IP address was compared with the organization's list of trusted ranges and wasn't allowed. The request has to come from a listed address, or an admin or owner has to add the address to the list.